Suppose an instruction to Claude should start applying at turn twenty of a conversation and stay in force afterward. In the Claude Messages API, on a supporting model such as Claude Opus 5.6, a developer places a new entry in `messages` at that spot and sets its role to `"system"`. No special content format is needed: a string works, and so do content blocks, as with ordinary `user` or `assistant` turns. This entry is called a mid-conversation system message, and it takes effect from where it sits.